**Missed paths and code wrongly called dead**

A file read can miss when a cited path is resolved from the workspace root; in the code-modernization plugin for Claude Code, such a read is told the file's location under the legacy root, and the live pane lists the read with a short note. According to the pane's README, the same mechanism keeps the model from labelling code dead that the map shows is reached, and from working out again what three stages of analysis had settled. That mechanism is named x-ray reads.